# Academy Enrollments in the Claude API

Claude Academy offers courses that the members of an organization can take, and an Academy Enrollment is the record of one member's progress in one of those courses. A member who signs up for three courses therefore has three enrollments. The Claude API exposes these records through the List Academy Enrollments endpoint, `GET /v1/organizations/academy/enrollments`.

Access depends on both the organization and the credential. The endpoint serves Claude Enterprise organizations only. Claude Platform (Claude Console) organizations cannot use it, and neither can organizations that have HIPAA readiness enabled. The accepted credential is an Admin API key that carries the `read:academy` scope.

The list has two boundaries. It covers current members only, and among their enrollments it includes only those that count toward the organization. An enrollment usually counts toward whichever organization the member was signed in to at the time of enrolling.

A response holds a `data` array of `AcademyEnrollment` objects. Each object has nine fields:

- `type`, with the value `"academy_enrollment"`
- `id`, a tagged ID that begins with `acen_`
- `actor`, the member who holds the enrollment
- `course_id` and `course_title`, which identify the course
- `status`, which says how far the member got
- `created_at`, `updated_at` and `badge_issued_at`, which are timestamps

The two course fields behave differently. `course_id` is always a string with the `acco_` prefix. `course_title` is the course's current title in English, and it is null once the course is no longer offered to the organization. A report that groups enrollments by course should group on `course_id` and use the title only as a label.